Interns rotate through a school-bus routing startup every semester, and the CTO keeps a spreadsheet reminding him to add and remove them from the team's Claude tooling. After subscribing through AWS, he opens the Claude Console expecting to manage that list there.

With Claude Platform on AWS, the Claude API platform tied to an AWS account, organization membership is managed in AWS IAM (AWS's access-control service) and not in the Claude Console. Signing in to the Claude Console is federated through IAM as well. A person gets in by assuming an IAM role that holds this permission:

```
aws-external-anthropic:AssumeConsole
```

The CTO's semester routine therefore moves to AWS. He makes sure a role carries that permission and controls in IAM which interns can assume it. Those who can then sign in from the **Claude Platform on AWS** service page in the AWS Console.